**Q: I maintain an MCP server with a slow build tool. How can it tell whether Claude Code will accept an asynchronous reply to `tools/call`?**

Answer the long-running `tools/call` with a task, using the messages that the MCP tasks extension defines, and check each request first. On a protocol revision 2026-07-28 connection, every request carries Claude Code's client capabilities at:

```
params._meta["io.modelcontextprotocol/clientCapabilities"]
```

Under `extensions` in those capabilities, look for:

```
"io.modelcontextprotocol/tasks": {}
```

A `tools/call` request that can't become a task omits that extension, so the check belongs on each call. If you answer with a task when the extension is absent, the call fails with the tool error `Unsupported result type 'task' for tools/call`.